**`MessageParamRole` is gone from the Claude API Go SDK v2**

`MessageParamRole` and `BetaMessageParamRole`, along with constants such as `MessageParamRoleUser`, were removed in v2 of the Go SDK (API version `2026-10-21`). A `MessageParam` is now a union, and its role shows in which field is non-nil:

```go
// Before
if message.Role == anthropic.MessageParamRoleUser {
	blocks = message.Content
}

// After
if message.OfUser != nil {
	blocks = message.OfUser.Content
}
```

For the role as text, `message.GetRole()` gives a pointer to a `string`. The pointer is `nil` if none of the union's fields is set.